Marek inherited a nightly reporting script on TypeScript Agent SDK 0.2.x. It should finish talking to Claude, shut down, and carry on with the same conversation the following night. He needs the order of steps.

The V2 session API handles this with a fixed sequence: create, send, record the ID while streaming, close, and resume later.

```typescript
const session = unstable_v2_createSession({
  model: "claude-opus-4-7"
});
await session.send("Remember this number: 42");

let sessionId: string | undefined;
for await (const msg of session.stream()) {
  sessionId = msg.session_id;
}
session.close();

// Later
await using resumedSession = unstable_v2_resumeSession(sessionId!, {
  model: "claude-opus-4-7"
});
```

Marek stores `sessionId` between runs and hands it to `unstable_v2_resumeSession`. The `await using` form needs TypeScript 5.2+. Both `unstable_v2_` functions are unsupported and disappear in Agent SDK 0.3.142, so an upgrade means moving to `query()` with `options.resume`.